**Auto mode and connector tools in Claude Desktop**

Auto mode in Claude Desktop was improved by Claude Code 2.1.359 (January 5, 2027) for setups that use an organization's own provider or server. In a plan that Claude starts, connector tools that the user had already allowed began to run without a prompt, once auto mode's check was done. The check itself still comes first, and the change covers only connector tools with the user's earlier permission.